All 400 images in a stock photo agency's watermarking batch are done, and Claude already has the list, because the last file names went out in an update marked `running`. With nothing new to say, the developer plans to close the job with an empty result.

For an async tool call on the Claude API, a call whose outcome arrives after an initial `running` result, a final result still ends the call in this situation. The API accepts a `completed` result with no `content`, but Claude might then call `wait`, expecting more output. A short sentence is the recommended ending:

```json
{
  "type": "tool_result",
  "tool_use_id": "toolu_01",
  "content": "Job 12 has finished.",
  "status": "completed"
}
```

The file names don't need repeating, since the running result already delivered them.